A server-side Zoom integration may need to manage OAuth and tokens, consume webhook events, call REST API endpoints through typed wrappers and combine several modules in one server. According to the `rivet-sdk` skill of the Zoom plugin for Claude (partner-built, in anthropics/knowledge-work-plugins), one Node.js framework for JavaScript and TypeScript bundles these capabilities: the Zoom Rivet SDK.